The model gateway at a price-comparison site rejects any request that compels the model to call a specific tool. Its shopping agent, hosted on a self-hosted Claude Managed Agents server, works normally until it has to check something on the web.

That pattern matches how the server behaves: it sends a request that forces one tool only to run a `web_search` or `web_fetch` call. The field `forced_tool_choice_supported`, in the model's `models.settings` entry, says whether the model accepts such a request. With `false`, the server never forces a tool on that model.

```yaml
models:
  settings:
    acme-sonnet:
      fast_supported: false
      forced_tool_choice_supported: false
```

Here `acme-sonnet` is a model that the site added to the catalog, so its entry also carries the required `fast_supported` field. `models.settings` exists only in the settings file, and the servers must restart to read the edit.